**How to Run a Debugging Session with the Zoom Plugin's `/debug-zoom`**

These steps apply to the Zoom plugin, a partner-built Claude plugin in the anthropics/knowledge-work-plugins repository on GitHub. Its `debug-zoom` skill is a set of instructions that Claude follows when a user calls the skill as a slash command.

**Start the workflow.** The usage line is:

```text
/debug-zoom $ARGUMENTS
```

Replace `$ARGUMENTS` with a description of the problem. The skill's argument hint, `<symptoms, error, or failing flow>`, shows what belongs there. For example:

```text
/debug-zoom webhook events are not reaching my app
```

**Follow the five steps that the skill gives Claude.**

1. Claude is told to work out which layer of the integration is failing. The candidates are auth, API request, webhook, SDK init, media/session behavior and MCP transport.
2. With the layer identified, Claude is told to ask for the minimum missing evidence. Be ready to supply the exact error, the platform, the request/response, the event payload or the code path.
3. The skill next calls for 2-4 plausible causes, ranked by likelihood.
4. Claude is then told to route you to the most relevant deep references in the plugin's `skills/` directory.
5. The last instruction is to give a short verification plan so that you can confirm the fix.

**Confirm the result.** Apply the fix, then work through the verification plan from step 5 to check that the failure is gone.